**Q: Our Messages API responses show `"service_tier": "priority"`, yet nobody on my team ever turned that on. Is something misconfigured?**

Nothing is wrong. When an organization holds a Priority Tier commitment (reserved per-minute token capacity for a specific model version), its Messages API requests on the Claude API use Priority Tier by default. There's no opt-in step, because the `service_tier` parameter defaults to `"auto"`, which takes Priority Tier capacity when available and falls back to other capacity when not.

The commitment is the prerequisite, and Anthropic has stopped selling it. Existing holders keep Priority Tier through their contract end date. In Python, a call that omits the parameter lets you check the assigned tier:

```python
client = anthropic.Anthropic()

message = client.messages.create(
    model="claude-sonnet-4-6",
    max_tokens=1024,
    messages=[{"role": "user", "content": "Hello, Claude!"}],
)
print(message.usage.service_tier)
```